The risk platform rejects one of a family's three accounts, and the advisor asks whether nudging a weight slightly would get it through. The portfolio-rebalance-review skill in Anthropic's Claude for Financial Advisors plugin rules that out. When a write to the analytics platform fails, Claude is told never to drop a position, merge holdings, substitute a proxy the advisor didn't name, or adjust a weight to get past the rejection. It reports the failure with whatever the platform said, skips the analytics for that review and keeps Step 1's performance and holdings data. Because only one account was rejected here, not the whole household, the skill has Claude offer to leave that account out, with the total visibly adjusted, and analyze the rest. The decision belongs to the advisor, and the account itself is never reshaped.